**Q: Can I see who created each Compliance Access Key and when it expires, without the secrets landing in my logs?**

Yes. Read the `api_keys` array in the Compliance API's effective organization settings response. An entry looks like this:

```json
{
  "type": "compliance_api_key",
  "id": "apikey_01Hx7k2mP9nQ4rS6tU8vW0xY",
  "name": "Compliance Export Key",
  "scopes": ["read:compliance_activities", "read:compliance_org_data"],
  "is_active": true,
  "created_at": "2026-03-14T09:30:00Z",
  "created_by_id": "user_01Jz3a4bC5dE6fG7hI8jK9lM",
  "expires_at": null
}
```

`created_by_id` holds the creating user's ID, though it can be `null`, so handle that case. Expiry is in `expires_at`. The secret value is never part of the response. Deactivated keys stay in the array with `is_active: false`, which lets you review keys that had access earlier.